Clicking **Verify** during setup of customer-managed encryption keys (CMEK) makes Anthropic check the key you hold in your key management service. Claude Enterprise labels the same step **Add**. The check fails for a key that lacks your Anthropic organization ID. Claude Platform on AWS differs on this point: its key policy names your AWS account in place of the organization ID.